**After Claude Code compacted my conversation, the earlier messages vanished from view. I thought fullscreen was the only place to read them. Is that still so?**

That changed with Claude Code 2.1.361. The release, dated January 6, 2027, added a way to read messages from before a compaction outside fullscreen. It takes two keystrokes:

1. Press ctrl+o to open the transcript.
2. Press `o` while the transcript is showing.

The messages from before the compaction are then available to read without switching to fullscreen. The `o` key does this inside the ctrl+o transcript, so open the transcript first. If the shortcut does nothing, run `claude --version` to see whether your installation is older than 2.1.361.